**Dividing workers across sessions in a load run**

Adding connections to an MCP Inspector load test does not multiply the load. The concurrency and rate you set are totals shared by all the connections, and the workers are dealt out among them as evenly as the counts allow. Since the workers are split this way, you can't have more connections than workers. In flag terms, on an HTTP or SSE server, `--load-rate` and `--load-concurrency` are run-wide, and `--load-connections` is capped by `--load-concurrency`.